Maintainers who believe their Model Context Protocol (MCP) SDK deserves a higher tier cannot assign it themselves, because the final assignment rests with the SDK Working Group, which records both decision and rationale. Before approval, they assess the SDK against the tier requirements, file an issue containing the evidence in the GitHub repository modelcontextprotocol/modelcontextprotocol, and meet the requested tier's conformance threshold on their latest stable release. These steps together are called tier advancement.